# What a Zoom RTMS client asks for and what it receives

In Zoom RTMS, the client describes the media it wants in a handshake on the media WebSocket, and the content then arrives on that same socket as JSON messages labelled by `msg_type`. The RTMS lifecycle guide of the partner-built Zoom plugin, kept in the anthropics/knowledge-work-plugins repository, illustrates both halves.

On the request side, the guide's example sets `media_type: 9`, meaning audio plus transcript, and refines each through `media_params`. The audio it requests is raw (`content_type: 2`, RAW_AUDIO), sampled at 16kHz (`sample_rate: 1`), mono (`channel: 1`), encoded as L16 PCM (`codec: 1`), delivered as a mixed stream (`data_opt: 1`) and cut into 20ms chunks (`send_rate: 20`). The transcript it requests is TEXT (`content_type: 5`) in English (`src_language: 9`). Because `enable_lid` is false, the transcript stays in that language and does not switch on its own.

On the receiving side, the guide numbers five kinds of media message: audio is 14, video 15, screen share 16, transcript 17 and chat 18. They fall into two groups by how `content` is read. Audio, video and screen share carry base64 data that is turned into a buffer and processed along with `msg.user_name` and `msg.timestamp`. Transcript and chat carry plain text that is used directly beside `msg.user_name`. The two cases matching the audio-plus-transcript request show the difference:

```javascript
case 14:
  const audioBuffer = Buffer.from(msg.content, 'base64');
  processAudio(audioBuffer, msg.user_name, msg.timestamp);
  break;

case 17:
  console.log(`${msg.user_name}: ${msg.content}`);
  break;
```